`ThinkingConfigEnabled.builder().budgetTokens(N)` no longer works on Fable / Mythos 5/5.1/5.2, Opus 4.7+ or Sonnet 5+. The call sets a fixed thinking budget of N tokens in the Java SDK, and fixed budgets are removed on those models, so the Claude API returns a 400 when one is sent. The replacement is adaptive thinking, where Claude decides dynamically when to think and how much:

```java
// Returns a 400 on Fable / Mythos 5/5.1/5.2, Opus 4.7+, Sonnet 5+
.thinking(ThinkingConfigEnabled.builder().budgetTokens(2048).build())

// Use this on those models
.thinking(ThinkingConfigAdaptive.builder().build())
```